**Design note: an allowlist, an inventory and SBOMs for local MCP servers**

This note describes three records that an organization keeps for Model Context Protocol (MCP) servers running on users' machines, and how they work together.

*The allowlist* states what may run. It is short, names vetted servers, and pins the version of each. Published with it are four acceptance criteria for newcomers: the publisher can be identified, the source code is readable, provenance metadata exists, and an SBOM is available. The design goal is that installing an approved server takes less effort than installing an unapproved one.

*The inventory* states what does run. Each platform stores MCP client configuration files in known locations, which lets endpoint management tooling collect them. Collection is continuous, so the inventory is a live view of user, server, version and source.

*The SBOMs* state what is inside. An SBOM, or software bill of materials, lists the components that a piece of software is built from. Its value shows during a vulnerability incident, when the flaw may lie in the SDK that a server contains. Administrators then have to determine which machines run something built on the affected SDK version. SBOMs shorten that search from days to minutes.

These practices often do double duty. Software supply chain regulation, of which the EU Cyber Resilience Act is one example, increasingly expects SBOMs, update processes and vulnerability handling. Work done to manage local MCP servers therefore frequently serves an organization's regulatory context as well.